**A first session that differs from all the rest**

The rules engine for an amateur sailing-race scorer will take Claude more than one context window, the span of text it can work with in a single session. The developer has drafted one prompt, "build the scorer from this spec," and plans to send it every time the window resets.

Work that spans several context windows goes best with two prompts. The very first window gets its own, and its job is to set up a framework: Claude writes the tests and creates the setup scripts. Every later window gets the second prompt, which has Claude iterate on a todo-list.

```text
First window: Write tests for the scoring rules and create setup scripts.
Later windows: Work through the remaining items on the todo-list.
```

The developer's harness sends the first prompt once and the second prompt after each reset.